**Summary, signature and stream**

A thinking block from the Claude API holds Claude's reasoning output, and handling it involves its summary, its signature and the way it streams. The summary is the readable text, returned when `display` is `"summarized"` in `thinking`. The signature has to be stored whole; one that is cut short, changed or sent empty is rejected with a 400 error. In a stream there is a `signature_delta` event, and building the message with the SDK's helper keeps it.